**How risky is an admin sign-in with the `ant` CLI compared with my everyday login? Same thing with an extra flag, right?**

The reach is much larger. A usual sign-in with `ant`, the Claude Platform command-line tool, works in one workspace. An admin sign-in gets an access token with the `org:admin` scope for the Claude Admin API, and it can make changes across your whole organization.

The sign-in steps also alter your environment: they unset `ANTHROPIC_API_KEY` and export `ANTHROPIC_AUTH_TOKEN`. For that reason, run them in a shell that you set aside for administration, not the one you use for development. A dedicated shell doesn't isolate everything, though. `ant auth login --profile admin --admin` also makes `admin` the active profile, and your other shells use it until you switch back.